**Can I trim the front-end guidance in my prompt now that I'm on Claude Opus 4.8, or will the pages turn generic?**

You can trim it. For earlier models, Anthropic recommended the lengthier snippet in the frontend-design skill to avoid the generic patterns users call "AI slop." Claude Opus 4.8 generates distinctive, creative front ends with less prompting, and this short block works well:

```text
<frontend_aesthetics>
NEVER use generic AI-generated aesthetics like overused font families (Inter, Roboto, Arial, system fonts), cliched color schemes (particularly purple gradients on white or dark backgrounds), predictable layouts and component patterns, and cookie-cutter design that lacks context-specific character. Use unique fonts, cohesive colors and themes, and animations for effects and micro-interactions.
</frontend_aesthetics>
```

Use it alongside a concrete design spec or a request for several proposed directions, the two reliable ways to override the model's default style.